A restriction delivered only by your bootstrap server (the endpoint returning per-user Claude Desktop configuration) may be missing from some runs, along with server-only connectors and settings. This happens on 3.6556.1 or later when the app launches during an outage and the device has its own complete inference connection, unless that connection differs from the server's on 20.24353.0 or later. Duplicating the restriction in the device's configuration covers the gap. From 20.12914.0, the app makes three failed attempts over about two minutes before proceeding, while older versions proceed without waiting. The runs affected are those of due scheduled tasks.